**A message in Claude Desktop just failed with a vague error. We're on Claude Models on Google Cloud (Anthropic managed). Where do I find the real reason?**

Click **View details** on the failed message's error. That reveals the response Google sent back, and it is the starting point for troubleshooting Claude Desktop on 3P with Claude Models on Google Cloud (Anthropic managed), the Claude API that Anthropic operates and bills through Google Cloud. Two other errors serve the same purpose: the one from **Test connection** and the one that appears while a user signs in. Note the exact text or HTTP status, such as HTTP 403 or `invalid_client`, because each one points to its own set of things to check.